**Cell annotation, Reactome and GEO in Claude**

Combining cells and annotating them with scvi-tools is done in Claude through the Claude Science plugin called Single cell, which is also the one for GTEx Portal and CZ CELLxGENE CellGuide. A task involving STRING, Reactome, IntAct, or Complex Portal matches the Pathways plugin. If you need PRIDE, MGnify, MetaboLights, GEO, or ArrayExpress, the Claude Science plugin covering those five is Omics datasets.